# Workspace rate-limit overrides in the Claude API

An organization on the Claude API has rate limits of its own, and a workspace inside it can carry overrides: workspace-specific values for individual limiter types. The Set Workspace Rate Limits endpoint manages these overrides:

`POST /v1/organizations/workspaces/{workspace_id}/rate_limits/{rate_limit_id}`

Each call addresses one rate-limit group in one workspace, and it can set overrides, clear them, or do both.

The request body holds a `limits` array with at least 1 and at most 16 items. Every item is a `WorkspaceRateLimitUpdateValue` object made of a `type`, which names the limiter, and a `value`. The update is partial. A limiter type that appears in `limits` is changed, and a type that is absent keeps the value it already had.

What happens to a named type depends on its `value`. An integer from 0 through 9007199254740991 becomes the workspace's override for that type. A `null` removes the override, after which the workspace falls back to the organization limit. This body sets one override and clears another:

```json
{
  "limits": [
    {"type": "requests_per_minute", "value": 100},
    {"type": "tokens_per_day", "value": null}
  ]
}
```

An override cannot lift a workspace past the organization's ceiling. When the value is higher than the organization's own limit, the API stores it, yet the organization limit continues to apply, and the lower of the two numbers is the one enforced. If the organization's `requests_per_minute` limit for the group were 60, the override of 100 above would be saved and 60 would be enforced.

Changes take effect within about an hour, so enforcement of a new value may trail the successful response.